On Monday an analyst at a subscription business corrected the definition of an active customer. On Thursday a sales director asked the company's chat assistant for that count, got the old figure, and put it in a slide without a second look.

Anthropic's data team warned of this failure when describing its Claude Tag analytics agent in Slack. Its advice is to refresh skill files, the markdown instructions Claude reads, as often as the data models, which can change several times a day through a renamed column, a corrected metric definition or a deprecated table. With a stale skill, Claude gives the outdated wrong answer with full confidence. The team considers this especially damaging in Slack: the user may see only a data point or two, with no dashboard trend lines or related metrics for a "sniff test," and will likely accept it if the data is unfamiliar.